**Which limit types can I override per workspace through the Rate Limits API? Is it the same set for every group?**

No, the set depends on the `group.type` of the rate limit group you're updating. The Set Workspace Rate Limits endpoint, part of the Claude Admin API, takes a `limits` array of `{type, value}` entries, where `type` names the limiter. The standard settable types are:

- `model_group`: `requests_per_minute`, `input_tokens_per_minute`, `output_tokens_per_minute`, `input_tokens_per_minute_cache_aware`, `tokens_per_minute`, and `tokens_per_day`
- `web_search`: `tool_uses_per_second` and nothing else
- `batch`: `requests_per_minute` and nothing else

So you can give a model group a daily token cap, but you can't set token limits on a batch group. Model groups also take fast mode types where your organization's list responses show them. Setting workspace limits isn't available on Claude Platform on AWS.